# Code review: the credential in a chat export job

A pull request adds a job that lists chats through Anthropic's Compliance API (`/v1/compliance/*`) and can later delete them. Its shell configuration reuses the key from the team's model-calling service:

```bash
export CHAT_EXPORT_KEY="sk-ant-api03-..."
```

**Comment 1.** The `sk-ant-api03-` prefix marks a regular Claude API key. It authenticates calls to Claude models and does not authenticate compliance calls. The two key types that do are a Compliance Access Key (`sk-ant-api01-...`) and an Admin API key (`sk-ant-admin01-...`).

The author's second commit:

```bash
export CHAT_EXPORT_KEY="sk-ant-admin01-..."
```

**Comment 2.** This Console Admin API key is a type the Compliance API accepts, but it can't list chats. The request comes back as a 403:

```json
{
  "error": {
    "type": "permission_error",
    "message": "Missing required scopes. Got: ['api:admin', 'read:compliance_activities'] Needed one of: ['read:compliance_user_data', 'read:org_audit']"
  }
}
```

**Comment 3.** Please switch to a Compliance Access Key, created in claude.ai, with `read:compliance_user_data`. That scope covers chats, and also files, projects, project attachments, sessions, users and group members. Because the job has a delete step, the key needs `delete:compliance_user_data` as well.

```bash
export CHAT_EXPORT_KEY="sk-ant-api01-..."
```

**Comment 4.** If this key variable ends up in a shared compliance client, don't make it mandatory everywhere. On Claude Models on Google Cloud (Anthropic managed) and on Claude Platform on AWS, Compliance API calls use the platform's credentials rather than a key.